# Platform Migration Note: Language Support When a Claude Workload Moves Between Clouds

A team that moves a multilingual Claude workload from one platform to another has no language feature to switch on at the destination. Multilingual support, meaning Claude's ability to work in languages other than English, is a stable capability on every Claude model, and it is always on in both the Messages API and Managed Agents. Claude keeps strong performance across languages relative to English and does particularly well on zero-shot tasks, where the prompt contains no worked examples.

Status is stable on all seven platforms. What differs is which APIs multilingual support is listed for:

| Platform | Messages API | Managed Agents |
| --- | --- | --- |
| Claude API | Available | Available |
| Claude Platform on AWS | Available | Available |
| Claude Models on Google Cloud (Anthropic managed) | Available | Available |
| Amazon Bedrock | Available | Not listed |
| Amazon Bedrock (bedrock-runtime) | Available | Not listed |
| Claude Models on Google Cloud (Google managed) | Available | Not listed |
| Microsoft Foundry | Available | Not listed |

Similar names deserve a second look. Claude Platform on AWS has a Managed Agents listing, while both Amazon Bedrock entries list only the Messages API. The two Google Cloud offerings split the same way: the Anthropic-managed one lists both APIs and the Google-managed one lists the Messages API.

One item still belongs on the migration checklist. Always-on support does not tell Claude which language to answer in. Without an instruction, Claude works out the response language from the conversation. A production application should name the target language, most reliably in the system prompt, where the instruction stays stable through every turn.